**Q: Claude for Law School Clinics plugin, drafting. Case notes are missing a required fact. What happens?**

The draft flags the hole with a marker. In the Claude for Law School Clinics plugin (`legal-clinic` in Anthropic's claude-for-legal repository), the draft scaffold, which is the first-draft structure a student works from, shows this where a required fact is absent from the case notes:

```
[FACT NEEDED: ...]
```

From there the job belongs to the student, who has to go and obtain the missing fact. The plugin's README is brief about it: "Student gets the fact; no guessing."